A contractor inherited a hospital network's PingFederate setup with little documentation. Staff could authenticate but could not reach their Claude seats, and he suspected that sign-in and provisioning were reading different directory fields.

He can confirm an SSO/SCIM email mismatch with two separate traces. First, in the PingFederate Admin console, he locates the SP Connection for Claude, opens Attribute Contract Fulfillment, finds the `email` attribute and follows its source back to the IdP adapter or LDAP data store. Second, he opens the SCIM provisioning connector or outbound provisioning channel for Claude and follows the source of the email it sends. If the traces end at different directory attributes, the mismatch is confirmed, because Claude matches logins to seats only on an identical email string. The check is relevant for Enterprise plans and Console organizations using SCIM provisioning.